**Troubleshooting: people cannot reach a Claude organization through Ping Identity SSO**

*Applies to Claude Enterprise plans and Console organizations that use SCIM provisioning with PingOne or PingFederate.*

**What people report.** One or more of these appears during single sign-on (SSO):

- "Account creation is blocked": the person authenticates, but Claude finds no matching provisioned account.
- The person lands on a free personal account instead of the organization. This happens when organization creation is not restricted.
- "Check which account you're signed in to": the SSO callback shows a different email than the one entered at login.
- The Claude Code CLI shows an email mismatch error during authentication.

**Likely cause.** Claude pairs each SSO login with a provisioned seat by email, and the two strings must be identical. If SCIM provisioning draws the email from one Ping attribute and SAML/OIDC SSO draws it from another, the pairing fails and access is blocked.

**Narrow it down.** Count the people affected. When most or all provisioned users show the same email format mismatch, the fault is systemic and the fix belongs in the identity provider's SCIM attribute mapping. When only one or two people are affected, the issue is likely specific to their accounts, so open their profiles. In PingOne, go to Identities → Users → [User] and compare the Username and Email fields. In PingFederate with LDAP, open the person's LDAP record and compare `mail`, `userPrincipalName`, `sAMAccountName` and any other attribute used in the adapter mapping.

**Stop the free-account symptom.** Enable "Restrict organization creation" in the organization's Identity and access settings in Claude. With that setting on, people with mismatched emails no longer bypass the organization and create free personal accounts.